A 401 or a signature error in a Zoom Meeting SDK React Native app has three suspects: the claims in the signature that the backend generates, time skew, and a mismatch in the app credentials (the Meeting SDK Client ID and Secret). This diagnosis comes from the fast decision tree of the Meeting SDK React Native 5-Minute Preflight Runbook, a file in the partner-built Zoom plugin for Claude.